**Q: I sent `@Claude !mute` in the main channel to silence Claude channel-wide, and it's still replying to messages. What did I miss?**

Claude Tag doesn't have a channel-level mute. At a channel's top level, `!mute` just gets you this hint:

```text
:mute: Muting works per thread — reply `@Claude !mute` (or `!unmute`) inside the thread you mean.
```

To stop unprompted replies throughout a channel, change a setting: switch the channel's **How Claude participates** option to **Only when @-mentioned**. Keep `!mute` for individual threads, where it makes Claude stop replying in that one thread and leaves the rest of the channel unaffected.